**Advisors and the computer tool when replaying captures on Claude Fable 5.2**

Claude Fable 5.2 returns a 400 for an advisor other than `claude-fable-5-2` or `claude-mythos-5-2`. It does the same for a `computer_20251124` tool on platforms other than Amazon Bedrock. Neither case can be converted away in a captured request. To count preserved-thinking breaks (replayed `thinking` blocks that no longer match their conversation) in such traffic, measure on the model it uses today, provided that model runs the check.